Prompting a person on each click would happen if an approval function asked unconditionally, since the SDK consults it for all pending calls. To question only selected actions, return early for the others:

```typescript
const GATED = new Set(["javascript_exec", "file_upload"]);

// inside the approval function
const name = ctx.member;
if (!GATED.has(name)) {
  return true;
}
```

The function is the `confirm` option of the browser toolset, in beta in Anthropic's TypeScript and Python SDKs. The choice of which members (browser actions) need a human belongs to your code. A toolset constructed without the option never pauses to ask.